Pledge totals on a crowdfunding platform must survive simultaneous updates. For each change, the developer copies the diff into three separate review chats, runs a fourth for tests, and reconciles the overlapping comments by hand.

Claude Managed Agents (beta) handles this in one multiagent session, where a lead agent delegates to specialists running in parallel threads. No orchestration code is needed, because the lead's `system` prompt defines the procedure. With a "Concurrency reviewer" and a "Test writer" listed in `subagents.predefined_agents`, a lead on `claude-opus-5-6` is created through `client.beta.agents.create` in the Python SDK with:

```python
system="Make the change yourself. Then, in parallel, send the changed paths and invariants to three Concurrency reviewers and the module path and test command to Test writer. Merge and de-duplicate the reviewers' findings, check each against the code before acting on it, fix, and have Test writer re-run. Keep design decisions and the final summary for yourself."
```

One listed reviewer agent can be spawned many times, which supplies the three independent passes. The prompt has the lead verify every finding first and retain the design decisions and summary.